Anthropic's approval alone doesn't finish an application for Enterprise Frontier Safeguards (EFS) on Claude Platform. A customer who applies to Anthropic must also accept the EFS terms, which happens in the Verification Portal. The platform watches for both by calling `GET /v1/user_profiles/{id}` at scheduled intervals, and afterward it sets up the customer's bucket and key. What it looks for is the status `active` on three features of the user profile: `storage`, `cmek` and `human_review_exemption`.